**Getting 500s through our Claude Platform MCP tunnel, so I assume the MCP server itself is crashing. The only odd log is from cloudflared, something about ingress rules.**

If that line reads `No ingress rules were defined`, the cause sits in front of your MCP server: cloudflared has no local target to pass traffic to, and the caller receives HTTP 500. The cloudflared service needs two additions. One is the flag `--url http://localhost:8080`. The other is this setting on the same service:

```yaml
network_mode: "service:mcp-proxy"
```

Apply both of them together, since the fix consists of the flag and the network mode. MCP tunnels on Claude Platform are in research preview, with access by request.